Rewriting environment variables at runtime is how a ski-resort chatbot's developer has been switching workspaces, and it keeps causing confusion. The Claude Platform on AWS SDK client (in beta) accepts the region and workspace at creation, overriding `AWS_REGION` and `ANTHROPIC_AWS_WORKSPACE_ID`. The option names vary by language:

| Language | Region | Workspace |
| --- | --- | --- |
| Python | `aws_region` | `workspace_id` |
| TypeScript, PHP | `awsRegion` | `workspaceId` |
| Go | `AWSRegion` | `WorkspaceID` |
| Java | `.region()` | `.workspaceId()` |
| Rust | `.region()` | `.workspace_id()` |
| C# | `AwsClientOptions.AwsRegion` | `AwsClientOptions.WorkspaceId` |

In Python, the developer builds one client per workspace:

```python
from anthropic import AnthropicAWS

client = AnthropicAWS(aws_region="us-west-2", workspace_id="YOUR_WORKSPACE_ID")
```

The client raises an error when it can't find a workspace ID, or when it needs a region and can't find one.